`PermissionUpdate` is a dataclass in the Python Agent SDK that describes a programmatic change to permissions. Its one required field is `type`, which names the operation to perform. Six values are accepted: `"addRules"`, `"replaceRules"`, `"removeRules"`, `"setMode"`, `"addDirectories"` and `"removeDirectories"`. A `can_use_tool` permission callback can return a list of these objects in the `updated_permissions` field of `PermissionResultAllow`, the result that allows a tool call.

```python
update = PermissionUpdate(type="setMode", mode="acceptEdits")
```